YAML shorthand such as `name: {type: string}` or `required: [name, email]` is enough to express a schema for Claude's structured outputs when working at a command line. This fragment shows the placement:

```yaml
output_config:
  format:
    type: json_schema
    schema:
      type: object
      properties:
        name: {type: string}
        email: {type: string}
      required: [name, email]
      additionalProperties: false
```

Combine it with `model`, `max_tokens` and `messages`, and put the whole body between `<<'YAML'` and a closing `YAML` line. The command that reads and sends it is `ant messages create`.